**`client.organization.plugins` (Anthropic Python SDK)**

`client.organization.plugins` manages an organization's plugins. At /v1/organizations/plugins, `create(**params)` is a POST and `list(**params)` is a GET that returns `SyncPageCursor[Plugin]`. At /v1/organizations/plugins/{plugin_id}, `retrieve(plugin_id, **params)` is a GET, `update(plugin_id, **params)` is a POST and `delete(plugin_id)` is a DELETE. The Anthropic Python SDK returns `Plugin` from create, retrieve and update, and `DeletedPlugin` from delete.

```python
plugin = client.organization.plugins.create(**params)
plugins = client.organization.plugins.list()
gone = client.organization.plugins.delete(plugin_id)
```